The SigV4-signed Host header in Claude Code's requests changed in version 2.1.285 (September 29, 2026). SigV4 is the AWS request-signing scheme. For Bedrock, Mantle and Claude Platform on AWS requests sent to a base URL with a non-default port, Claude Code began including that port in the signed Host header.